Every Friday, Omar owes the founder of a coffee subscription business a short account of what customers complained about that week. He suspects the same questions keep returning and that the help material has holes, but he has only impressions from skimming chats.

The `chatway-support-insights` skill in the WooCommerce Customer Support by Chatway plugin for Claude is designed for this review. It analyzes Chatway customer conversations to identify three things: recurring issues, support trends and knowledge gaps. Its intended uses include weekly support inbox reviews, live chat trend analysis and support quality audits.

Omar's Friday report is a weekly inbox review, so he can ask Claude to analyze the week's Chatway conversations. The recurring issues test his suspicion about repeated questions, and the knowledge gaps speak to his doubts about the help material.